**Pre-launch checklist for a C# team using limited networking**

Complete this list before shipping an agent built with the C# SDK on Claude Managed Agents (beta), if its cloud sandbox uses `limited` networking. The Claude API rejects some calls from these sandboxes.

**Does the restriction apply?**

- [ ] We checked `AllowedHosts`, the C# name for the host allowlist. Go uses the same spelling, Java and PHP use `allowedHosts`, and the base name is `allowed_hosts`.
- [ ] We noted whether it lets sandbox code reach `api.anthropic.com` and whether that code calls the Claude API. If both are true, the restrictions apply. The host entry is no promise that calls succeed.

**What does the sandbox code do?** Flag each item that is present, and plan to move the affected calls out of the sandbox.

- [ ] It creates or updates agents, sessions, environments, or deployments.
- [ ] It saves vault credentials with API calls.
- [ ] It redeems a fallback credit.
- [ ] It changes memory stores with API calls.
- [ ] It runs a self-hosted worker inside the sandbox.

**What can stay as it is?**

- [ ] The agent's use of mounted memory stores is left alone. Memory store restrictions concern Claude API calls only.

**Which credentials did we search for?**

- [ ] The search covered more than API keys. Claude API access tokens and other Claude credentials can also fail on the restricted calls, so code that authenticates with them was reviewed too.
- [ ] No flagged call was closed as "fixed" merely by changing its credential type.